**Manufact in the Claude Marketplace: Deployments and Servers**

Manufact is a plugin listed in the Claude marketplace under the tagline "Deploy and monitor MCP servers". According to its listing, the plugin lets users deploy, monitor and manage MCP servers and MCP Apps in Manufact, a service the listing calls "the cloud built for MCP". The name therefore refers both to the plugin added to Claude and to the cloud where the servers and apps are deployed.

The plugin exposes its functions as tools, each identified by a name. Two groups of those names match the two verbs in the tagline.

*Deploying.* Six tools concern deployments. `deploy` and `stop_deployment` are named for actions, while `list_deployments` and `get_deployment` are named for lookups, the first across deployments and the second for a single one. Logs come in two separate tools: `get_deployment_build_logs` for the build and `get_deployment_runtime_logs` for runtime.

*Monitoring.* Another six tools carry "server" in their names. `list_servers` and `get_server` follow the same list-and-get pattern as the deployment tools. `get_server_domain` concerns a server's domain, and `list_server_events` concerns its events. Two breakdown tools complete the group, one by client (`get_server_client_breakdown`) and one by tool (`get_server_tool_breakdown`). Alongside them, the Manufact plugin provides `get_observability_overview`, the only tool with "observability" in its name.

Of these thirteen tools, eleven begin with `get_` or `list_`. The two exceptions, `deploy` and `stop_deployment`, both belong to the deployment group; every server tool starts with one of the two lookup prefixes.